Administrators limiting what users can reach in Claude Desktop had several controls in the baseline MDM key set, which was listed under v1.3036.0 on 2026-04-16. Whether users may add their own MCP servers is the boolean `isLocalDevMcpEnabled`, and whether the Claude Code tab is allowed is the boolean `isClaudeCodeForDesktopEnabled`. Lists are set as arrays: managed MCP servers go in `managedMcpServers`, built-in tools to disable in `disabledBuiltinTools`, permitted workspace folders in `allowedWorkspaceFolders`, and permitted egress hosts in `coworkEgressAllowedHosts`.